A worktree gives each local Claude Code session its own working copy of a repository. Cloud threads in a Claude Code project, the cloud sessions Claude starts for your tasks, don't need worktrees. Each cloud thread clones its repositories into its own cloud sandbox and works on its own branch. Projects are in public beta on Pro, Max, Ultra, Team, and Enterprise plans.